Message Threads work together with `cache_control` in the Claude API: the setting can be used on a thread. Threads also have an effect on price and on rate limits, which matters to anyone estimating cost or capacity. For implementation, Message Threads have SDK helpers by language, so a developer looks for the helper that matches the language of the project.